**Our ticket router and a small coding agent both run on Claude Haiku 5.5, and neither sets effort. What are we getting, and is it sensible?**

Both run at `medium`, the Messages API default for Claude Haiku 5.5. That is also the recommended starting level for most work, agentic coding included.

Routing fits the model well: Claude Haiku 5.5 is meant for high-volume, latency-sensitive tasks such as classification, extraction, and routing. It supports all five effort levels, which are `low`, `medium`, `high`, `xhigh`, and `max`. You pick one with `output_config.effort` on the request. Effort is this model's main control for how much it thinks, and quality, latency, and cost move along with the amount of thinking.